**Why is Claude Desktop asking our users to approve the sign-in settings our bootstrap server sends? I thought that prompt had nothing to do with login.**

It has included them since Claude Desktop v1.26832.0 (2026-08-06). For third-party (3P) deployments, that release added the settings that decide where users sign in for inference to the one-time bootstrap consent prompt. The settings covered are:

- the Azure AI Foundry Entra tenant and client,
- Bedrock IAM Identity Center,
- the Vertex OAuth client and workforce identity,
- gateway OIDC.

An administrator can approve them ahead of time. Setting `trustBootstrapDelivery` to `true` in your device-management profile accepts these sign-in settings for everyone in advance.